Creating a workspace with Terraform on Claude Platform on AWS and then working in it is a two-configuration job. The second configuration carries the new workspace's ID in its `provider "anthropic"` block, so the first has to be applied beforehand. That first configuration places the workspace in whichever region its provider block gives as `aws_region`, and the Anthropic Terraform provider resource that does the creating is `anthropic_workspace`.